**`client.authToken` doesn't hold my Bedrock key anymore**

*Our health check reads the key off an `AnthropicBedrock` instance in TypeScript. It broke with v1. While I'm here: can I make the client ignore a key and use our AWS credentials?*

The property moved. `AnthropicBedrock` in the v1 packages keeps its key in `client.apiKey`, whereas v0 stored it in `client.authToken`. Point your health check at `client.apiKey`.

For the second part, pass `apiKey: null`. On the TypeScript v1 AWS and Bedrock clients for Claude, that value now clears the key, and the client signs its requests with AWS credentials. When upgrading, move `@anthropic-ai/bedrock-sdk` or `@anthropic-ai/aws-sdk` to v1 together with `@anthropic-ai/sdk` v1, the release for API version `2026-10-21`.